Ten minutes before a provisioning run, the developer of a restaurant table-booking tool wants quick proof that the admin sign-in works, using a call that changes nothing.

Listing service accounts does the job. These are the non-human identities of Workload Identity Federation (WIF) on Claude Platform, and the Admin API endpoint that lists them requires an OAuth token with the `org:admin` scope. In the Python SDK, the client is built with no arguments:

```python
client = anthropic.Anthropic()

for service_account in client.organization.service_accounts.list():
    print(service_account.id, service_account.name)
```

In a terminal, the SDK sends the access token found in `ANTHROPIC_AUTH_TOKEN`. `ANTHROPIC_API_KEY` has to be unset first, because the SDK uses the key instead of the token while that variable is set. In an automated workload configured for federation, the same code works without an exported token, since the SDK performs the federation exchange itself.